While freeing disk space, Noor deleted several folders under `.claude/worktrees/` in her web agency's repository. The next morning she resumes a Claude Code session that had been working in one of them, half expecting it to fail.

The session still opens. Those folders were worktrees, separate working directories that Claude Code sessions use to keep edits apart. If a session's worktree directory no longer exists when you resume, Claude Code resumes the session in the directory you launched Claude from. It tells you that the worktree is gone and clears the session's worktree binding, the link between the session and that worktree. Noor launched from the main checkout, so the resumed session now runs there, and she keeps that in mind before asking Claude for further edits.